**Q: Our Linux client on the Zoom Video SDK has to cope with passwords, proxies and requests to control a camera. Are there dedicated classes for that sort of thing?**

There are, in the "Handlers" category of the Zoom plugin's Linux API reference. It lists six classes:

- `IZoomVideoSDKPasswordHandler` is the password handler.
- `IZoomVideoSDKRecordingConsentHandler` deals with recording consent.
- `IZoomVideoSDKCameraControlRequestHandler` deals with camera control requests.
- `IZoomVideoSDKRemoteCameraControlHelper` is for remote camera control.
- `IZoomVideoSDKProxySettingHandler` covers proxy settings.
- `IZoomVideoSDKSSLCertificateInfo` holds SSL certificate info.

Camera control involves two of them, one for the requests and one for the remote control itself.